**The `container` parameter with an expired ID**

The `container` parameter of a Claude API request selects an existing code execution container by ID, but it can't revive one that has expired. Containers expire 30 days after creation, and a request that references an expired one returns an error instead of restoring it. Sending the same request again with `container` omitted gives it a new container.